# How to Escalate From Claude Opus 5.6 to Claude Fable 5.2

When quality falls short, raise effort first and change models second. These steps apply to the Claude API.

1. **Establish a baseline on Claude Opus 5.6.** It is the suggested first model for most workloads and is built for long-running agentic coding and knowledge work. Demanding reasoning and long-horizon agentic work can go straight to Claude Fable 5.2.

2. **Know what effort controls.** Adaptive thinking means the model chooses how much to think, guided by the effort parameter. It is always on for Claude Opus 5.6, Claude Fable 5.2 and Claude Sonnet 5.6. Claude Haiku 5.5 has adaptive thinking too, without the always-on designation.

3. **Raise effort and rerun your evals.** Claude Opus 5.6 defaults to `medium`, like Claude Sonnet 5.6 and Claude Haiku 5.5. Set effort explicitly to test a higher level.

4. **Switch if results still miss the target.** Evals that fall short on Claude Opus 5.6 at higher effort are the signal to use Claude Fable 5.2, whose default effort is `high`.

5. **Measure latency.** Both models are rated Moderate within the current lineup, against Fast for Claude Sonnet 5.6 and Fastest for Claude Haiku 5.5. Real response time depends on thinking effort, prompt length and output length.

6. **Recalculate caching costs.** A prompt cache read costs 5% of the base input price on Claude Opus 5.6 and 2.5% on Claude Fable 5.2. With base input at $4 and $8 per million tokens respectively, both work out to $0.20 per million. Claude Fable 5.1 also uses 2.5%, Claude Opus 5.5, Claude Sonnet 5.6 and Claude Sonnet 5.5 use 5%, and other models use 10%.